Fatima is building an integration for anthropic-sdk-typescript that relies on a third-party package. Only some users will want it, and she is deciding whether everyone who installs the SDK should get that package too.

They shouldn't, according to the repository's CLAUDE.md. It tells contributors to avoid a new runtime dependency unless it is absolutely necessary, and an optional integration must not add its dependency for users who don't use it.

That leaves the case where the optional package is missing at runtime. CLAUDE.md requires the code that needs it to fail with an error that names the package to install. Fatima keeps the dependency optional and writes the error message so that it states the package name.

The repository already has an optional dependency: `zod` is an optional peer dependency, because callers pass their own zod schemas and the SDK has to use the caller's copy.